For a single page that opens the week with cash, sales, pipeline, your calendar and the one item most in need of your attention, Claude's Small Business plugin offers `/monday-brief`. Having saved reports run on a schedule, with a short business snapshot attached, is the role of `/report-pack`. Each of the two runs the skills `business-pulse` and `report-builder`. Creating a rerunnable report from a plain-English description and any data source is what `report-builder` does by itself.